Your project's number, as opposed to its ID, is the value that confirms you're in the correct Claude Console organization on Claude Models on Google Cloud (Anthropic managed). Compare it with the row called **Google Cloud project number**, found by opening **Settings** and then **Organization**. A missing row is itself a signal: it probably means the browser is signed in to a different organization.